Summaries of Claude's thinking come back with no extra setting on Claude 4.6 and earlier models, once the request has turned thinking on. To get empty `thinking` fields from Claude Sonnet 4.6 (`claude-sonnet-4-6`) instead, the Messages API request has to say so:

```json
{"thinking": {"type": "adaptive", "display": "omitted"}}
```

The same choice is available under manual extended thinking (`type: "enabled"`). The setting responsible is `display`, whose default on these older models is `"summarized"` and whose only other value is `"omitted"`. A block returned with an empty field still gets passed back to the API.